**I moved our Claude API summarizer to a smaller model for speed and read some outputs next to the old ones. They look fine. Good enough to call quality verified?**

You picked a sensible cheap check. When a project has no eval, comparing old and new outputs side by side on a sample of real inputs is a low-effort way to look at what a latency change did to the answers.

It doesn't replace an eval, though. Your results still count as "quality not checked", so report the timings as a direction and avoid calling the change a win. Keep that label on the diff, the report and any commit message if you decide to ship. To establish that quality held, build an eval with `/claude-api build-eval` and run the change against it.